**Q: "AI-native SDLC," "agentic SDLC," "AI SDLC." Different things?**

They are the same thing. Anthropic's "The AI-native SDLC playbook" says the shift is also called the agentic SDLC, the AI SDLC or agentic software development, and only the labels differ. SDLC means software development lifecycle. The playbook describes the AI-native version as a reimagined process that combines the old control objectives with new enforcement. The linear flow becomes a loop, AI is embedded at each point, and handover between stages is automated to address the manual, clunky handoffs of the traditional process. Traditional and AI-native are presented as the two ends of a spectrum, and the playbook says most organizations sit somewhere between them.